# Troubleshooting: 400 error about `resources` on a self-hosted Managed Agents environment

**Symptom.** A request in Claude Managed Agents (beta) that targets an environment created with `config: {type: "self_hosted"}` fails with status 400 and this message:

```
Environment env_... is a self-hosted environment. `resources` are not supported with self-hosted environments.
```

**Cause.** The request attaches a `file` or `github_repository` resource. Anthropic mounts those resources into the container when it runs the container, which is the `cloud` case. A self-hosted sandbox runs on your infrastructure, and Anthropic does not mount files or repositories into it. The message reads as if all resources were refused, but one type does get through: `memory_store` is the single resource type that self-hosted environments accept.

**Fix.** Remove the `file` and `github_repository` entries and deliver the content yourself:

1. Put a pointer to the content, such as a repository location, in the session's metadata with `sessions.create(metadata={...})`.
2. Have your orchestrator, the code that prepares the sandbox, read that pointer.
3. Fetch the files or clone the repository before the work is dispatched.

**If the failing request is a deployment.** A deployment that targets a self-hosted environment is held to the same rule as a session. It may carry `memory_store` resources, and it may not carry `file` or `github_repository` resources.

**Related symptom: no memory store option in the Console.** The Console's deployment form does not offer memory stores when the target environment is self-hosted. The missing option is a limit of the form, so attach the store through the API or an SDK.